Claude turns design inspiration images into an editable spreadsheet that consolidates its research. The file includes style definitions, material options by category, price comparisons and direct links. In the kitchen example from the Claude Academy use case "Turn inspiration into design plans," the result was a 4-sheet workbook, with sheets named Style Guide, Material Database, Three Complete Packages, and Investment Strategy & ROI.